**What happens when Claude Code can't confirm a release is genuine**

If Claude Code is unable to confirm that a release is genuine before installing it, the install doesn't happen, and whatever version you already have continues to run. This can occur with either `claude install` or `claude update`. You'll see the version and a reason in parentheses in the line `Release verification failed for Claude Code <version> (<reason>). The update was not installed.`